The Claude Sonnet 5 system prompt page belongs to the Claude Platform release notes and is located at https://platform.claude.com/docs/en/release-notes/system-prompts/claude-sonnet-5. It publishes the system prompt, meaning the standing instructions supplied to the model, that Claude Sonnet 5 runs with on claude.ai and in the Claude apps. Those two surfaces, claude.ai and the Claude apps, define what the page covers. The model in question is a legacy Sonnet model whose Claude API ID is `claude-sonnet-5`.